**Summaries attached to the wrong articles after a batch run**

*Weird one. I zip my array of articles with the results of a Claude API Message Batch in Ruby, and some summaries land on the wrong article. Shouldn't the first result belong to the first request?*

No. Results of a Message Batch arrive in any order, so position tells you nothing about which request produced an entry. The link is `custom_id`, the label you set on each request when creating the batch. It comes back as `entry.custom_id`. Replace the zip with a hash keyed by that value:

```ruby
by_id = {}
client.messages.batches.results_streaming(batch.id).each do |entry|
  by_id[entry.custom_id] = entry.result
end

result = by_id["article-42"]
```

Choosing a `custom_id` built from your own article identifier, such as `"article-42"`, makes the lookup direct.